The developers of a museum audio guide retired the Amazon S3 bucket that their Claude Platform workspace wrote to. They took it off the workspace, deleted the storage destination and removed Anthropic's IAM roles. Later, someone lists the bucket and is surprised to find objects still in it.

This is expected with customer-owned storage for Enterprise Frontier Safeguards (EFS), a beta feature. Stopping use of a bucket leaves data behind, and the two kinds of data leave in different ways:

- Transcripts and Safety Cases that are already in the bucket stay until the bucket's lifecycle rules expire them.
- Sealed Safety Data stays after Anthropic's access is removed, until the customer deletes it.

For the museum team, the Transcripts and Safety Cases go when the lifecycle rules reach them, and deleting the remaining Sealed Safety Data is a task that the team does itself.